A customer shouldn't find out after the fact that their Claude API requests now run under 30-day retention. For a platform that decides it will no longer offer zero data retention (ZDR) to one of its end customers (its customers who applied to Anthropic for ZDR), the sequence is to tell that customer and only then move the requests into the workspace with 30-day retention.